# What a Managed Agents async tools client has to remember

A Claude Managed Agents session created with `async_tools={"type": "enabled"}` can have several tool calls open at once, and its event stream can drop. A Python client therefore keeps four collections:

```python
seen: set[str] = set()      # event IDs already handled
closed: set[str] = set()    # IDs of calls that have a result
asked = {}                  # custom calls waiting for a confirmation echo
approved: set[str] = set()  # IDs of calls this client allowed
```

**`seen`** makes replay safe. A stream sends only new events, so each connection opens `client.beta.sessions.events.stream(session.id)` first, then lists `client.beta.sessions.events.list(session.id)` and keeps the events that have `processed_at`. The client handles `itertools.chain(history, stream)` and ignores known IDs. Before a new `user.message`, it also adds the IDs from `client.beta.sessions.events.list(session.id, types=["session.status_idle"])`, so an older turn's idle can't end the new turn.

**`closed`** receives every result in the history before any history event is handled. It takes `custom_tool_use_id` from `user.custom_tool_result`, `tool_use_id` from `agent.tool_result` and `user.tool_result`, and `mcp_tool_use_id` from `agent.mcp_tool_result`. Closed calls are skipped, and tool code checks the set before an irreversible step.

**`asked`** holds each `agent.custom_tool_use` event whose `evaluated_permission` is `ask`. The tool starts only when the server echoes `user.tool_confirmation` with `result == "allow"` and the call is still not closed.

**`approved`** records the calls that this client allowed itself. The function that runs a tool raises `PermissionError` for an `ask` call missing from the set and reports it as an error result. A confirmation sent by anyone else never makes this client run the tool.

These collections live in memory. To run each call once across a restart, record a call's event ID before starting it, and its result before sending it, in storage that outlives the client.